Tools that a user had turned off can be on again once a device running some older Claude Desktop versions moves to the Enterprise Admin Console. Newer versions preserve both kinds of choice, turning off a tool or connector and having Claude ask before using a tool, although a connector named differently in the organization doesn't inherit them. Preserving these choices takes automatic import on Claude Desktop 20.12914.0 or later.